migration-helper is a subagent template for framework or version migrations in the claude-automation-recommender skill of Anthropic's claude-code-setup plugin. A subagent is a specialized Claude instance with its own context window and tools. The skill recommends migration-helper when the framework version is very old, when deprecation warnings signal breaking changes, or when architectural refactoring is planned. It plans and executes migrations incrementally with Read, Write, Grep, Glob and Bash. Of the skill's eight templates, it alone uses opus instead of sonnet, with the reason given as "complex reasoning needed."